An operations manager at a furniture maker has crammed data cleanup, analysis and a written recommendation into one enormous request, and he wants a more orderly way to run the job. Anthropic's "Best practices for prompt engineering for 2026" describes prompt chaining for this kind of work. Chaining breaks a complex task into smaller sequential steps with separate prompts. Each prompt handles one stage, and its output feeds into the next instruction, so every individual task is easier.

Rewording his single message will not achieve this, because the article notes that chaining cannot be implemented in a single prompt. It is typically implemented using workflows or programmatically. The manager has no code set up, but the article says prompts can also be provided manually after receiving each response. He can send the cleanup prompt, wait, and then pass the result into the analysis prompt.